**Q: A Claude for Outlook error ends with "If this keeps happening, tell your administrator that Claude for Outlook needs Opus 4.7 or later, or Sonnet 5 or later." We already serve one. What gives?**

On Foundry direct and `anthropic`-format gateways, 400, 401, and 403 errors can carry that sentence. Those three and the 404 can also have a Learn more link to Model availability. Either sign means Outlook has a list of model IDs for the connection and accepts none. The list holds the Claude models your gateway lists or the ID entered on "Enter model name", or, on Foundry direct, deployments with default names.

Outlook reads family and version from the ID, so serving a supported model isn't always enough. An error without the sentence or link can have the same cause.